**Naming one file does not cap the changes at one**

Consider a deployment file that points to an agent file and an environment file, in a repo where a memory store was synced earlier. Applying just the deployment also applies that agent and environment, in dependency order, and fills in their IDs. The memory store is covered too, since `claude-lock.json` already records it. This wider reach is how the Anthropic CLI's `ant apply` (2.18.0 or later) builds a plan for Claude Managed Agents resources, so preview it in full:

```sh
ant apply --dry-run -v deployments/nightly.md
```